A server's `name` in the beta MCP connector is the required string that identifies one Model Context Protocol (MCP) server in a Claude Messages API request. It must be unique, and exactly one MCP toolset in the `tools` array must refer to it. A server entry in `mcp_servers` containing `"name": "example-mcp"` is therefore matched by this toolset:

```json
{"type": "mcp_toolset", "mcp_server_name": "example-mcp"}
```